# Worked example: a nightly review deployment with `ant apply`

This example schedules a code-review agent using `ant apply`, the `ant` CLI command (version 1.30.0 or later) that creates Claude API resources from files. It assumes that `agents/reviewer.md` and `memory_stores/review-notes.yaml` already exist in the project.

Start with the environment, `environments/cloud.yaml`. The comment on its first line points the YAML language server at the environment schema; a memory store file would use `memory_store.json` at the end of the same URL.

```yaml
# yaml-language-server: $schema=https://platform.claude.com/schemas/ant/beta/environment.json
name: review-env
description: Cloud container with limited networking for review sessions.
config:
  type: cloud
  networking:
    type: limited
    allow_package_managers: true
```

Next comes the deployment, `deployments/nightly.md`. Its frontmatter is the request body, and its prose is the message that starts every session.

```markdown
---
name: Nightly review
agent: ../agents/reviewer.md
environment_id: ../environments/cloud.yaml
resources:
  - path: ../memory_stores/review-notes.yaml
    access: read_write
schedule:
  type: cron
  expression: "0 3 * * *"
  timezone: America/Los_Angeles
---

Review any open pull requests. Start with the oldest.
```

No IDs appear in this file. Wherever the API wants another resource's ID, the file gives a relative path. `ant apply` creates the resources in dependency order and substitutes the real IDs. The `agent` path goes to the API as `{type: agent, id, version}`, while the `environment_id` path goes as the environment's ID. The memory store is attached through a `resources` entry that pairs its `path` with `access: read_write`.

Apply everything from the repository root:

```bash
ant apply .
```

After you approve the plan, the lockfile `claude-lock.json` has an entry for every file in the project.